`mcp_server_name` links a tool entry to a declared MCP server in the `agent.md` of Field monitor, a Claude Managed Agents quickstart. Its value, `notion`, matches the `name` of the server under `mcp_servers`. Notion access takes both entries:

```yaml
mcp_servers:
  - name: notion
    type: url
    url: https://mcp.notion.com/mcp
tools:
  - type: mcp_toolset
    mcp_server_name: notion
```

The server entry gives the type and URL, while the `mcp_toolset` entry adds that server to the agent's tools.